An organization whose beta Access Transparency log has seen no new events still finds its latest checkpoint signed by the new key after an ECDSA key replacement, because Anthropic reissues the latest checkpoint for every organization. The reissue happens on the same day that the new key begins signing and the matching `axt-verify` release comes out. That shared day is called the switch date.